`responded` is the value that appears in `status.reason.type` once a respond request to Anthropic's Safety Cases API (beta) succeeds. The API answers with HTTP 200, and the body is the Safety Case itself, now closed. Getting that result back is the confirmation that Anthropic has received the organization's response to the case it sent for investigation.